Lena runs the support chat backend of an online bike shop. When a request to Claude fails on the server side, she wants her logs to show what kind of error the service named, which HTTP status came back and what the response said.

The Anthropic C# SDK exposes these details on two exception types. `AnthropicServiceException` means the service reported an error. It carries the parsed `ErrorType`, such as `InvalidRequestError`, `RateLimitError` or `OverloadedError`, when the body names one. `AnthropicApiException` is its non-2xx form and adds `StatusCode` and `ResponseBody`:

```csharp
catch (AnthropicApiException e)
{
    Console.WriteLine(e.ErrorType);
    Console.WriteLine(e.StatusCode);
    Console.WriteLine(e.ResponseBody);
}
```

Lena catches `AnthropicApiException` to get all three. Her logging should allow for responses whose body names no error type, since `ErrorType` is parsed from the body.